**Giving one group a tool that others cannot reach through Claude**

When a single group needs Claude to work with a system and nobody outside the group should be able to trigger that, the answer in Claude Tag is to connect the tool to the group's private channel alone. The connection method is the one used for public channels. People outside the channel cannot direct Claude to the tool. Inside it, Claude's actions are capped by the permissions of the account made for Claude, which holds no more access than the work requires.